Microsoft Foundry offers the Claude Messages API with a status of Available, and that status extends to all models. The Messages API is the interface for direct model prompting, best suited to custom agent loops and fine-grained control. Foundry's support is the same as that of the Claude API, the three AWS platforms and the two forms of Claude Models on Google Cloud.